**Q: I've administered our Claude organization for a while. My understanding is that the December 2026 change to the Organization settings menu rearranges things but doesn't touch our permissions or break our links. Do I have that correct?**

Yes, according to Anthropic. Its Dec 10, 2026 changelog entry on the new Organization settings menu in Claude states: "Your settings, permissions, and links stay the same." What changes is the layout and one page name. Pages are grouped into collapsible sections, Billing and Usage sit in a new Spend section, History is called Billing history, and Back to app moves to the bottom of the menu. The entry described the menu as rolling out on Team and Enterprise plans.